**Q: How do I enable the redesigned chat panel in the Claude Code VS Code extension? And can I go back?**

Open VS Code settings, go to the User tab, and check the option called New Look. Its setting ID is `claudeCode.newLook`. Then reload the VS Code window. New Look is Anthropic's name for the redesigned chat panel and sessions list in the Claude Code extension, announced on December 7, 2026, and it works in extension version 2.1.333 or later.

Going back is possible, and it uses the same control: the New Look setting that enables the redesign is also the one that turns it off.